# Steps, calls and sessions in Claude Agent SDK usage data

Token and cost figures from the Claude Agent SDK make sense only when you know which scope each one covers. There are three scopes, and they nest.

**A step** is the smallest unit: one request to Claude and the response that comes back. Every step yields one or more assistant messages, and those messages carry token counts.

**A `query()` call** is one invocation of the SDK's `query()` function. It often spans several steps, because Claude may answer, run tools, receive their output and then answer again. The call usually closes with a single `result` message. Two situations produce more than one:

- In streaming input mode, a single call carries several user turns, and every turn sends its own `result`.
- In single message input mode, work that is still running in the background after the last turn, such as a background command or a subagent, can add another `result`.

**A session** is a chain of `query()` calls tied together by a session ID, which later calls pass through the `resume` option. Results from a resumed call report what the entire session has spent, earlier calls included. A call that stands alone reports only its own cost.

The SDK surfaces usage at two levels. Assistant messages give the per-step token breakdown. The result message gives the cumulative estimate in `total_cost_usd` along with a cost breakdown by model. That cost is a client-side estimate rather than billing data.

This structure is the same in the TypeScript and Python SDKs. They share one cost model and report at the same level of detail. Moving between them changes only what the fields are called and how deeply the per-step usage is nested.